# How to set up Claude Cowork for an ad performance recap

**1. Connect your tools.** Connectors let Claude Cowork work directly with your systems, and you control the permissions and access. In Cowork, go to **Customize → Connectors**. Three connectors are suggested for this job:

- **HubSpot**, which pulls campaign performance and attribution so that the recap ties spend to pipeline.
- **Google Drive**.
- **BigQuery**, which is optional. It queries ad-platform and GA4 data from your warehouse instead of you pulling exports.

**2. Build a working folder.** Drag the platform exports, the campaign brief, and last period's recap deck into a single folder on your machine. The exports and earlier deck in such a folder could look like this:

```
Campaigns / Spring-Launch / performance
  google-ads-export.csv
  meta-ads-export.csv
  ga4-conversions.csv
  recap-deck-wk16.pptx
```

**3. Point Cowork at the folder.** The folder works in both directions. Cowork reads its inputs from there, and it writes the analysis, the recap deck, and the link to the artifact back to the same place.

**4. Send the prompt.** With the folder selected in Cowork's chat bar, paste this:

```
Analyze this campaign's ad performance and build the recap deck: what worked, what didn't, and what we change next time. Post a digest to the team Slack with the top three movers, and create a shared artifact I can refresh from the underlying data.
```

**5. Collect the results.** Open the working folder to find the analysis, the deck, and the artifact link, and check the team Slack for the digest.